**A `TaskCompleted` command hook that runs `npm test`**

This `TaskCompleted` command hook for Claude Code is a bash script that ties task completion to the test suite. It reads the event JSON from stdin, extracts `task_subject` with `jq`, and runs `npm test`. A failing run writes a message naming the task to stderr and exits with code 2, so the task is not marked completed. A passing run reaches `exit 0`.

```bash
#!/bin/bash
INPUT=$(cat)
TASK_SUBJECT=$(echo "$INPUT" | jq -r '.task_subject')

# Run the test suite
if ! npm test 2>&1; then
  echo "Tests not passing. Fix failing tests before completing: $TASK_SUBJECT" >&2
  exit 2
fi

exit 0
```